A front-end developer is designing a viewer that replays one cloud-run Cowork conversation step by step. Before drawing the layout, he needs to know which kinds of content he can fetch, and whether to reserve space for pictures or for the assistant's reasoning.

The call he needs is the remote session messages endpoint in Anthropic's Compliance API, where a remote session is a Cowork session that runs in an Anthropic-managed cloud environment:

```
GET /v1/compliance/apps/sessions/remote/{claude_remote_session_id}/messages
```

He replaces `{claude_remote_session_id}` with the identifier of the session he wants, and the endpoint retrieves that one session's transcript. The transcript contains user prompts, assistant responses, and tool calls and results. Thinking blocks and images are not included. His viewer therefore needs components for prompts, responses, tool calls and tool results, and this endpoint supplies nothing for a reasoning panel or an image gallery.